A developer who needs Claude to reason before answering, and who sends only Messages API requests, is covered on a Microsoft platform and on a Google-run one, with every Claude model available. The picture changes for Managed Agents, which does not appear in the thinking availability for either of them. Thinking is the name of that reasoning feature. The two platforms with this listing are Microsoft Foundry and Claude Models on Google Cloud (Google managed).